The Compliance API includes Security posture data, in beta for Claude Enterprise organizations since November 5, 2026. One endpoint returns an organization's current Security posture results:

```
GET /v1/compliance/organizations/{organization_id}/security_posture
```

The Compliance API's Activity Feed covers changes. It records changes to attestations on the **Security posture** page, which is found in claude.ai under **Organization settings**.